Mei administers the self-hosted environment where her company's Claude Code sessions run. Those sessions send requests that need saved credentials, and she is looking for a component that attaches them.

That component is the self-hosted Agent Proxy, which adds saved credentials to requests from sessions in a self-hosted environment. The Claude Code command `claude self-hosted-agent-proxy` runs it, with four subcommands:

- `download` fetches the pinned proxy version.
- `run` starts the proxy.
- `status` shows whether it is ready.
- `doctor` checks its health.

```bash
claude self-hosted-agent-proxy status
```

Before planning the rollout, Mei should note the limits. The self-hosted Agent Proxy is Linux only and is in public beta, and she should use Claude Code v2.1.352 or later with it.